**Questions and answers: events in the Code Modernization Playbook's sample code**

Three of the modernized code samples in Anthropic's Code Modernization Playbook publish or react to events. All three are illustrative.

*Where does an event appear in the C-to-Java claims sample?*

It appears near the end of the `processClaim` method. The method first keeps the C program's business steps: validating the claim, calculating the payout and updating the status. It then publishes a claim event and saves the claim through a repository:

```java
    publishClaimEvent(claim);
    return claimRepository.save(claim);
```

*What does the inventory function react to?*

The Python3 AWS Lambda function `lambda_handler` goes through `event['Records']` and parses each body as JSON. It calls DynamoDB's `update_item` with the expression `SET qty_on_hand = qty_on_hand + :qty_change`. A reorder alert goes out immediately when stock is at or below the reorder point, with no wait for a nightly batch:

```python
      if response['Attributes']['qty_on_hand'] <= response['Attributes']['reorder_point']:
          send_reorder_alert(response['Attributes'])
```

Errors are logged and re-raised.

*How do the trading microservices communicate?*

They use asynchronous events. `OrderService`, a REST controller that uses `@CircuitBreaker`, stores the order as `PENDING_RISK_CHECK`, publishes an `OrderCreatedEvent` and answers with an accepted response. `RiskService`, which has its own data store, listens for the event and publishes one of two results:

```java
  @EventListener
  @Async
  public void handleOrderCreated(OrderCreatedEvent event) {
    // Independent risk calculation with its own data store
    RiskAssessment assessment = performRiskAssessment(event.getOrder());

    if (assessment.isApproved()) {
      publishEvent(new RiskApprovedEvent(event.getOrderId(), assessment));
    } else {
      publishEvent(new RiskRejectedEvent(event.getOrderId(), assessment));
    }
  }
```